**How to fill in a service inventory entry for a self-hosted worker**

Many teams keep a short record of each external API that a service depends on. These steps produce an accurate record for a service that runs self-hosted workers, meaning processes on your own host that claim queued work for Claude Managed Agents sessions.

1. **Name the API.** Self-hosted workers are supported by the Managed Agents API. Mark it as beta and write down its required beta header, `managed-agents-2026-04-01`.
2. **List the endpoints.** The data handling terms for Managed Agents apply to `/v1/agents`, `/v1/sessions` and `/v1/environments`.
3. **Give zero data retention (ZDR) its own line.** Those three endpoints are not eligible for ZDR, apart from self-hosted Managed Agents under Legacy ZDR.
4. **Give HIPAA a separate line.** The same endpoints are not eligible for HIPAA. Merging this line with the ZDR line would suggest a shared exception, but only ZDR has one. HIPAA ineligibility holds for all Managed Agents sub-features.
5. **Describe what is stored.** Sessions are stateful resources, so a transcript remains in place until you delete it.

A finished entry can be as short as this:

```text
API:          Managed Agents (beta)
Beta header:  managed-agents-2026-04-01
Endpoints:    /v1/agents, /v1/sessions, /v1/environments
ZDR:          not eligible, except self-hosted Managed Agents under Legacy ZDR
HIPAA:        not eligible (all Managed Agents sub-features)
Transcripts:  persist until deleted
```

The entry fits an always-on worker that polls continuously as well as a webhook-triggered worker that wakes on `session.status_run_started`. It also fits workers built on the `ant` CLI or on the Python, TypeScript or Go SDK, with the caveat that only the SDK workers can be triggered by webhooks.